**Code review: listing Claude models with the Anthropic C# SDK**

A pull request adds a console program meant to print every model that the Claude API lists. The submitted `Program.cs` reads:

```csharp
using System;
using Anthropic;

record Report(int Count);

var client = new AnthropicClient();
var count = 0;

await foreach (var m in client.Models.List())
{
    Console.WriteLine(m);
    count++;
}

Console.WriteLine(new Report(count));
```

**Comment 1: the record is misplaced.** The file rightly uses the plain form for a Claude API program, with `using` statements followed by top-level statements. In that form, a record sitting above `var client = new AnthropicClient()` produces CS8803, since top-level statements must precede type declarations. Records, classes and structs all go after the last statement.

**Comment 2: the loop iterates a task.** What `client.Models.List()` hands back is a `Task<ModelListPage>`. `await foreach` cannot consume it directly, so this line will not compile. Await the call first and store the page.

**Comment 3: choose the right loop.** The usual repair is `foreach (var m in page.Items) {...}`, but `Items` covers only one page. This program is supposed to print all results, so it needs `page.Paginate()` with `await foreach`, which goes through every page.

The revised file:

```csharp
using System;
using Anthropic;

var client = new AnthropicClient();
var count = 0;

var page = await client.Models.List();
await foreach (var m in page.Paginate())
{
    Console.WriteLine(m);
    count++;
}

Console.WriteLine(new Report(count));

record Report(int Count);
```